**Q: We have negotiated rates, so list-price spend figures are wrong for us. Can the Claude apps gateway meter at what we actually pay?**

Add a `pricing` block to `gateway.yaml`. It makes the Claude apps gateway meter spend at contracted rates instead of USD list price. The block takes a `multiplier` and a list of `overrides`, each naming an `upstream` and a `model` along with `input`, `output`, `cache_read` and `cache_write` rates.

```yaml
# Placeholder rates, not real contract prices
pricing:
  multiplier: 0.85
  overrides:
    - { upstream: anthropic, model: claude-sonnet-4-6, input: 3.30, output: 16.50, cache_read: 0.33, cache_write: 4.125 }
```

`pricing` has a prerequisite: the file must also contain an `admin:` block or a `managed:` policy. With `managed:`, the same rates are also sent to signed-in clients.